**Post-incident note: a metrics endpoint became reachable through a Claude Enterprise MCP tunnel**

*Background.* An MCP tunnel lets Claude reach MCP servers inside a private network. A proxy in that network receives each request and forwards it along a route, which points at an internal host and port.

*What happened.* In this example, a team ran a ticket-search MCP server and published its health check and metrics on the same port as the MCP endpoint, with no authentication on either. They created a route to that port and assumed that it would publish the MCP endpoint alone. A later audit showed that the metrics path answered through the route as well.

*Cause.* A route works at the level of host and port, so each path served there is exposed. The team had also expected the proxy to screen callers. It doesn't authenticate its caller at all, which meant that any process able to reach the proxy, including an unrelated job inside the company network, could reach the ticket-search server and its open paths. The tunnel doesn't authenticate to the MCP server either, so the server had no tunnel identity to check.

*Corrections.*

1. The health check and metrics moved to a second port that has no route. An MCP server with no sign-in would belong on an unrouted port for the same reason.
2. Every path left on the routed port now requires authentication.
3. The OAuth metadata, token, and registration endpoints stayed open on the routed port. Those three kinds are the only ones that can remain there without authentication.

*Follow-up.* Before a new route is approved, the server's maintainers list all paths on the target port and mark how each one is authenticated.